A software architect at an insurance company is sketching an assistant with dozens of tools. Two questions stall him: what picks the next tool, and what happens when a task needs unusually careful planning?

Genspark's Super Agent, the system at the center of its AI workspace, shows one production answer. It runs an agent loop, in which a model chooses each step instead of following a fixed plan. At every step Claude decides which of the 150+ available tools to call next, when to gather more information, when to backtrack, and when to summarize and return a result.

For the most demanding planning problems, Genspark adds a stage. It fans out to multiple frontier models in parallel and uses Claude to reconcile their plans into one. The architect should note the condition: Anthropic's customer story describes the fan-out for the hardest planning cases.